Volunteers at a food bank fill in the same field three ways: "tomorrow", "March 1" and "next Monday". Ravi wrote the saved request they run from Claude Code, an MCP prompt on his Python MCP server, and nothing in it tells them what format to use. The format matters, because Claude Code splits input at each space and drops the second word of an unquoted `next Monday` without a warning.

The place to say how to write each argument value is the docstring. The MCP Python SDK turns it into the prompt's description, which Claude Code shows beside the prompt in the list that opens on typing `/`.

```python
@mcp.prompt()
def plan_pickup(day: str) -> str:
    """Plan the pickup route. Give the day as a date like 2027-03-01."""
    return f"Plan the donation pickup route for {day}."
```